**Our Sign in with Claude refreshes started failing with `invalid_client`. I've gone over our client assertion twice and it looks fine. What else could it be, and are those refresh tokens lost?**

Look at the app's **Permissions** tab. For signing in with Claude, which is in beta, `invalid_client` on a refresh has another possible cause besides a failed client assertion: **Offline access** might be turned off for your app.

If it's off, turn **Offline access** back on. Refresh tokens that were still valid work again once you do, so those tokens aren't lost and those people don't need a new sign-in for this reason.